# Header audit: a Claude Opus 4.1 coding agent bound for Claude Opus 5.6

A coding agent built on the Messages API for Claude Opus 4.1 sends four beta headers. This audit records what happens to each one on Claude Opus 5.6, which needs fewer headers.

| Header sent today | Action for Claude Opus 5.6 |
|---|---|
| `interleaved-thinking-2025-05-14` | Remove |
| `token-efficient-tools-2025-02-19` | Remove |
| `output-128k-2025-02-19` | Remove |
| `fine-grained-tool-streaming-2025-05-14` | Replace with a setting on individual tools |

An agent that starts from Claude Opus 4.5 removes `interleaved-thinking-2025-05-14` and `effort-2025-11-24`, and makes the same replacement as in the last row.

**The streaming replacement.** The agent has two user-defined tools, a file writer and a short lookup, and only the file writer needs fine-grained streaming. The file writer's definition gains this setting, and the lookup stays as it is:

```text
eager_input_streaming: true
```

**One header worth adding.** A task budget tells Claude Opus 5.6 how many tokens it has for a full agentic loop. The feature is in beta and requires the `task-budgets-2026-03-13` header. Trying it is recommended for migrations from Claude Opus 4.8, 4.7, 4.6, 4.5, and 4.1.

**Which method to call.** A request that uses no beta feature goes through the SDK's standard Messages method. The agent's one-shot requests qualify once the four headers are gone. Requests that carry a task budget still use a beta feature, so that rule does not cover them.

**The output limit.** Thinking counts toward `max_tokens` on Claude Opus 5.6, so a low value can cut off a long turn. The starting values are 128,000 for agentic coding or 64,000 for other work at `xhigh` or `max` effort. This agent writes code, so it starts at 128,000 and streams the response, as both limits call for.